**`/bg` and macOS background agents in Claude Code 2.1.153**

`/bg` is a Claude Code command for background sessions. Version 2.1.153 changed what happens when it is run while Claude is responding: the response continues in the background session instead of being dropped. That version also changed background agents on macOS, where they started appearing as "Claude Code" in Privacy & Security and keeping their permission grants across upgrades.